Customers report that the user list page sometimes fails. A web developer wants to find the failing requests in Datadog and then follow one of them from start to finish.

He searches APM spans, and he already knows the query language, because span query syntax mirrors log query syntax. The endpoint reference in the `datadog-api` skill of Anthropic's claude-tag-plugins repository gives this example, which matches the `web` service, the `GET /users` resource and status codes of 500 and above:

```
service:web resource_name:"GET /users" @http.status_code:>=500
```

The query goes into the filter of `POST /api/v2/spans/events/search`, or into `filter[query]` on `GET /api/v2/spans/events`.

Once he has the ID of one failing trace, he reconstructs it with a second span search using `trace_id:<id>`, sorted by `timestamp`.